Two mobile developers at a fitness startup, Elena on iPhone and Bao on Android, are chasing a video problem in their live coaching app. They want detailed logs from both builds, in files that are easy to recognize.

Their app uses the native Zoom Video SDK. The Zoom plugin's testing guide in Anthropic's knowledge-work-plugins repository enables verbose logging the same way on both platforms, by setting `enableLog = true` on `ZoomVideoSDKInitParams`. A second property, `logFilePrefix`, names the log files.

Elena writes it in Swift:

```swift
// iOS
let initParams = ZoomVideoSDKInitParams()
initParams.enableLog = true
initParams.logFilePrefix = "videosdk_debug"
```

Bao writes it in Kotlin:

```kotlin
// Android
val initParams = ZoomVideoSDKInitParams().apply {
    enableLog = true
    logFilePrefix = "videosdk_debug"
}
```

The class and property names are identical in the two languages. The prefix "videosdk_debug" is the guide's example value, and the pair keep it on both builds.